**My app streams both schema-shaped replies and strict tool calls from Claude. Can one handler assume they arrive in the same rhythm?**

It can't, because the two structured outputs features stream differently.

JSON outputs, which you request with `output_config.format`, come through one key and value at a time. Strict tool inputs, from tools marked `strict: true`, have two possible patterns: one parameter at a time, or everything at once at the end of the call. Your handler should accept either.

Avoid hard-coding expectations about chunk size as well, since the size of the streamed pieces might change. For both features, look at the stop reason in the `message_delta` event before using what you received.